**Q: I've put a lot of work into my CLAUDE.md. Does it gradually update the model as I use Claude Code? And what does "inference" mean?**

CLAUDE.md does not update the model. Lydia Hallie's July 7, 2026 article explains that a Claude model's weights, the numbers where everything it "knows" lives, are set during training and are read-only by the time you send requests. Nothing in your prompt, CLAUDE.md or context changes them. General programming knowledge such as TypeScript, popular frameworks or idiomatic Go was encoded into the weights at training time. Inference simply means using the model after training is done, with the weights fixed.